**Q: How do I write an explicit null `speed` on a refusal fallback entry in the Claude API SDKs for Python, TypeScript, Ruby and PHP?**

A fallback entry names a model to try after a refusal. Each SDK expresses the `null` speed in its own way.

Python:
```python
{"model": model, "speed": None}
```

TypeScript:
```typescript
{ model, speed: null }
```

Ruby:
```ruby
{model: model, speed: nil}
```

PHP:
```php
BetaFallbackParam::with(model: $model)->withSpeed(null)
```

A `null` speed differs from omitting the field. In client-side fallback, it removes `speed` from the retry of a fast mode request. In server-side fallback, it gives standard speed with the `server-side-fallback-2026-07-01` beta, but counts as not set with `server-side-fallback-2026-06-01`.